The Claude API's model list for programmatic tool calling breaks into five families. Opus contributes seven models (5.6, 5.5, 5, 4.8, 4.7, 4.6, 4.5). Mythos contributes four (5.2, 5.1, 5, Preview), and Sonnet also contributes four (5.6, 5.5, 5, 4.6). Fable has three (5.2, 5.1, 5), and Haiku has one (5.5). All of them can call your tools from code in a code execution container through the Messages API, using the code execution tool at `code_execution_20260120` or later.